Next week Fatima, who manages a customer support team, has to present her proposed ratings to a group of fellow managers. Her team was reorganized mid-year, and she wants one document that holds the ratings and the background together.

Typing `/performance-review calibration` in Anthropic's human-resources plugin produces a calibration prep document, which readies a team's ratings for that kind of group discussion. The template in the `performance-review` skill has six sections. Team Overview is a table of employee, role, level, tenure, proposed rating and notes. Rating Distribution counts the ratings across the team. Calibration Discussion Points lists the employees whose ratings may need discussion. Promotion Candidates and Compensation Actions each ask for a justification per person.

Manager Notes comes last and holds context the calibration group should know, such as team changes, org shifts and project impacts. Fatima's reorganization belongs there.